Elena's documentation team has an approval tool that reviews what Claude Code writes. It works for short pages, but whenever Claude tries to write a long manual chapter, the write fails with `Permission prompt tool returned an invalid result`. Her tool echoes the full request back in every reply.

The tool is the one passed to `--permission-prompt-tool`, which answers each waiting call with an allow or a deny. When this error comes only with inputs of about 40 KB or more, the tool should not copy the input into `updatedInput` (the field of the `allow` object that changes the input) or into a deny's `message`.

To approve a chapter unchanged, it can return just `{"behavior": "allow"}`; v2.1.86 through v2.1.206 also needed `"updatedInput": {}`. To change an input that large, Elena has to raise her prompt tool's output limit.